**Checking a requester's spend while the request is pending**

Someone reviewing pending spend limit increase requests through the Claude API may want to know where each requester's spending stands. The list call supplies this in the same response: every pending request returned by the beta organization endpoint `GET /v1/organizations/spend_limit_increase_requests` comes with live spend information about its requester. That information is found in the request object's `spend_summary` field.